**Q: Our ticket just says "implement error handling." What would a more specific version look like?**

Anthropic offers one in its October 2025 article "How to integrate APIs seamlessly": "add exponential backoff for 429 responses with jitter to prevent thundering herd." A 429 response is the HTTP status an API returns when a client has sent too many requests. Exponential backoff lengthens the wait after each failed attempt, and jitter adds randomness to that wait. A thundering herd is many clients retrying at once. Anthropic presents this as the kind of action item a team gets, in place of the vague instruction, after asking Claude to rank integration risks in API documentation.